**What the MCP tunnel setup component needs to authenticate**

Authenticating through Workload Identity Federation takes three inputs when provisioning a Claude Platform MCP tunnel (research preview): a federation rule ID of the form `fdrl_...`, an organization ID, and an OIDC JWT from the identity provider of the host. The audience on the rule must equal the audience requested for that JWT. The `setup` service in the compose file picks these values up from environment variables:

```yaml
    environment:
      - ANTHROPIC_FEDERATION_RULE_ID
      - ANTHROPIC_ORGANIZATION_ID
      - ANTHROPIC_IDENTITY_TOKEN
```